**Working with a very big PDF**

A big PDF should not be loaded into memory whole, according to the pdf skill reference (`REFERENCE.md`) of the claude-agent-sdk-demos research agent from Anthropic, which advises streaming approaches in its place. Handling one page at a time is another option it gives, and the tool it names for that is the Python library pypdfium2. When the file itself needs to be broken up, the recommended command is:

```bash
qpdf --split-pages
```